**Q: I'm building a model picker for an app that depends on web fetch. Which 5-series Claude models can I list?**

Claude's web fetch tool, which retrieves full content from specified webpages and PDFs, supports these 5-series model IDs:

- Fable: `claude-fable-5-2`, `claude-fable-5-1`, `claude-fable-5`
- Mythos: `claude-mythos-5-2`, `claude-mythos-5-1`, `claude-mythos-5`
- Opus: `claude-opus-5-6`, `claude-opus-5-5`, `claude-opus-5`
- Sonnet: `claude-sonnet-5-6`, `claude-sonnet-5-5`, `claude-sonnet-5`
- Haiku: `claude-haiku-5-5`

You can also list `claude-mythos-preview`. For that model, Claude Mythos Preview, web fetch is available on the Claude API and Microsoft Foundry, so show it in the picker only when the app runs on one of those two platforms.